`--profile` and `ANTHROPIC_PROFILE`, which name a saved login in the Anthropic CLI, both beat the Claude Platform on AWS settings (`ant` 1.42.0 or later, newer for `ant apply`). So do `ANTHROPIC_API_KEY`, `ANTHROPIC_AUTH_TOKEN`, Workload Identity Federation variables, `ANTHROPIC_GOOGLE_CLOUD_PROJECT`, `ANTHROPIC_GOOGLE_CLOUD_WORKSPACE_ID` and `ANTHROPIC_GOOGLE_CLOUD_LOCATION`. Leave out the flag, remove those variables, and then check that AWS is reported as the active credential:

```sh
unset ANTHROPIC_API_KEY ANTHROPIC_AUTH_TOKEN ANTHROPIC_PROFILE
ant auth status
```